The InfoTrack plugin in the Claude marketplace groups four contract preparation tools under the prefix `contract_prep__`:

```
contract_prep__create_nsw_contract_orders
contract_prep__get_applicable_certificates
contract_prep__order_certificates
contract_prep__update_front_pages
```

Two of the four names refer to certificates, one refers to NSW contract orders and one to front pages. InfoTrack itself is listed as a plugin for Australian legal, property and compliance searches through Claude.